A small team built a support-ticket sorter on Claude Platform on AWS, Anthropic's Claude API reached through an AWS account. The model name is hard-coded in four services, and nobody plans to touch it again. A new hire asks whether that model will be offered forever.

The team should not count on it. Anthropic regularly retires older Claude models as safer and more capable ones launch. It publishes all API deprecations together with recommended replacements, at https://platform.claude.com/docs/en/about-claude/model-deprecations.

That list tells the team whether the model their sorter uses is being deprecated and which model Anthropic recommends in its place. A practical routine is to check the list periodically and keep the model name in one configuration value, so that switching to the recommended replacement takes a single edit rather than changes in four services.